Two fresh files, `ca.crt` and `ca.key`, sit on the laptop of an engineer who is linking a publisher's manuscript database to claude.ai. Neither Anthropic's side nor the cluster knows about them yet.

The "Your own CA" option of an MCP tunnel in Claude Enterprise needs three actions here. First, an Owner helps add the certificate authority (CA) to the tunnel. Second, the engineer replaces the `certificates` block in the Helm chart's `values.yaml`:

```yaml
certificates:
  caSecret: tunnel-ca
```

Third, from the directory with both files, the engineer creates the Secret that hands the CA to the stack's setup component:

```bash
kubectl -n mcp-tunnel create secret generic tunnel-ca \
  --from-file=ca.crt --from-file=ca.key
```

The namespace `mcp-tunnel` matches the install's name. Because the Secret contains the key, anyone able to read Secrets in that namespace can read it.